**We already track DORA metrics and sprint velocity. My understanding is that Claude Code's contribution metrics are meant to sit next to those rather than replace them. Do I have that right?**

Yes. Anthropic designed contribution metrics in Claude Code to complement your existing engineering KPIs (key performance indicators). Its recommendation, given at the January 29, 2026 beta launch, is to use them alongside DORA metrics, sprint velocity or other measures in order to understand directional changes from bringing Claude Code to your team. What contribution metrics add is GitHub-based data on pull requests merged and lines of code committed with and without Claude Code assistance, plus per-user contribution data.